`--permission-mode auto` is passed in `claude_args` by every workflow step that runs the Claude Code action in the anthropics/claude-agent-sdk-typescript repository. Two kinds of step count as running the action. One references it directly:

```yaml
uses: anthropics/claude-code-action
```

The other uses a local action that has a `claude_args` input. The repository's CLAUDE.md names this protection "auto permission mode".